A data engineer at a university system merges the Claude activity history of three campus organizations into one table, each fetched with a key restricted to that organization. What looks like the same sign-in shows up three times with different identifiers, and he suspects his loader is broken.

The Compliance API feed at `GET /v1/compliance/activities` is behaving as designed. Some sign-in, failed sign-in and sign-out activities, and some changes to the parent organization's security settings, apply to several organizations. The feed records a copy of such an activity for each organization it applies to. Each copy has its own `id`, which is why removing duplicates by `id` does not collapse them. To tell the copies apart, he reads `organization_id` and `organization_uuid`, which identify the organization that the activity was copied to.